**Buying credits right after a first link**

A customer signs up for Claude, links to your app straight away, and hasn't configured billing. Claude Platform OAuth linked billing (beta) permits that order, but the Claude API can't charge them yet. Point them to platform.claude.com/spending/billing to purchase credits and send the request again, allowing for a delay before the purchase counts; if refusals continue, try later. The code tells you their state. Billing set up with no credit yields `402 linked_organization_spend_limit_reached`, and billing not yet set up yields `403 user_profile_not_billable`.